After a merger, a manufacturer's maintenance-diagnosis assistant has to move off the Claude API and onto whichever cloud the parent company picks. The assistant depends on Claude reasoning through fault codes before recommending a repair, and the lead developer needs to know whether any option removes that ability or downgrades it to a preview.

The capability is thinking, Claude's working-out ahead of an answer, and its status is stable on all of these platforms:

- Claude API
- Amazon Bedrock
- Amazon Bedrock (bedrock-runtime)
- Claude Platform on AWS
- Claude Models on Google Cloud (Anthropic managed)
- Claude Models on Google Cloud (Google managed)
- Microsoft Foundry

Whether the parent company chooses AWS, Google Cloud or Microsoft Foundry, thinking is available as a stable feature. The chosen model must also be one that supports thinking, such as `claude-opus-5-6` or `claude-sonnet-5-6`.